**Q: I'm new to token pricing. What does Claude Opus 5.6 cost, and is there a cheaper way to run a big pile of requests?**

Prices are quoted per million tokens, abbreviated MTok. Claude Opus 5.6 charges $4 per million input tokens and $20 per million output tokens. As an example, 2 million tokens in and 1 million tokens out comes to $8 plus $20, or $28 at base prices.

For a big pile of requests, look at the Batch API, which discounts both input and output by 50%. That brings Opus 5.6 to $2 per million input tokens and $10 per million output tokens, and the same example job to $14.